**Which directory serves which path in commerce-agents**

The shopping and merchant agents of the anthropics/commerce-agents repository run on three paths, and each path has its own directory inside a role. For Managed Agents, the manifest directory with its derived `system.md` and the role's MCP server are in `managed-agents/`. The Claude Agent SDK version, an agent given as `ClaudeAgentOptions` plus a console, is in `runtime-agent-sdk/`. The Messages API classes `ShoppingAgent` and `MerchantAgent`, along with the merchant analysis delegate, are in `runtime-messages-api/`. The five flows of a role, one `SKILL.md` apiece, live in `skills/`.